**I've stayed on Claude Fable 5.1 because I figured the newer version would raise my bill. Is there any data on that?**

There is for one workload, and it points the other way. On Anthropic's defect-search benchmark on Claude Managed Agents, Claude Fable 5.2 working alone both scored higher and cost less than Claude Fable 5.1 alone at matching effort.

| Effort | Fable 5.2 F1 gain | Fable 5.2 cost saving |
| --- | --- | --- |
| `low` | 3.6 points | 32% |
| `medium` | 3.8 points | 37% |
| `high` | 6.1 points | 21% |

At `high`, that was F1 0.909 for $563 per run against 0.847 for $716. A newer model can raise or lower cost per task, so test the upgrade on your own tasks before switching.